Overdue tasks and at-risk items can be picked out for a leadership update straight from a team's project tracker, and project status, completed items and upcoming milestones can be pulled in automatically. This depends on a project tracker connector being connected. Under that condition, Claude is instructed to do both jobs by the status-report skill in Anthropic's Operations plugin.